A data engineer's scheduled job asks for the current day's numbers on connected tools in Claude and gets an error. She also notices that a figure stored on Tuesday no longer matches when she requests the same day on Friday.

Both symptoms are expected with Get Connector Usage (`GET /v1/organizations/analytics/connectors`), the beta Claude API endpoint for Claude Enterprise organizations that requires a `read:analytics` key. Its data is typically available with a 1-day lag, and the lag varies by query. The error for a too-recent date names the latest available day, so she can read that day from the error and request it instead. Figures may also be revised by a few percent over the following days. Her job should therefore fetch recent days again and overwrite the stored values instead of treating the first result as final.